A week after her design studio changed login services, Mei notices that colleagues still get into Claude through links sent by email. Before the change, the company login was the only way in.

The cause is the Require SSO setting, which makes single sign-on (SSO) mandatory. When a Claude or Claude Console organization switches identity providers, "Require SSO for Claude" and "Require SSO for Console" are turned off before the old SSO connection is deleted. Connecting the new provider doesn't restore them. Require SSO stays off until an administrator turns it back on, and until then people with addresses on the verified domains can sign in via email link.

Because the studio required SSO before the switch, Mei tests the new connection first and then turns Require SSO back on for whichever of Claude and Console had it.